**Q: I need a read-only picture of how our Claude Enterprise org is configured. Is there a Compliance API scope for org-level info, and can it see plugins or connectors?**

Select `read:compliance_org_data` on your Enterprise Admin API key. It reads organization metadata, meaning names, types, roles and groups, and it also reads effective settings and security posture.

Plugins and connectors are included. A key with this scope can call all `GET` endpoints of the Plugins API and all `GET` endpoints of the Connectors API, the latter being in beta. Keep in mind that it is a Compliance API scope, so it works only while the Compliance API is on.